A session create request that carries `initial_events` (events sent at creation) in Claude Managed Agents (beta) is rejected in these cases:

| Condition | Status |
| --- | --- |
| More than one `user.define_outcome` event | 400 |
| A `user.define_outcome` event without a `rubric` | 400 |
| More than 100 file-sourced `document` content blocks | 400 |
| A request body over 32 MB | 413 |

The limit of 100 `document` blocks counts across the whole list of events, not per event.